**Q: I stored an API token as a vault `environment_variable` credential for Claude Managed Agents, and when the agent prints the variable it isn't my token. Is the credential broken?**

That is how it's meant to work. The agent's shell only ever sees an opaque placeholder, and the real secret is substituted at egress, when the request leaves the sandbox. This credential type works in cloud environments and is not yet supported in self-hosted sandboxes.

One case can go wrong: a client that validates the credential's format locally may reject the placeholder. If yours does, switch to a host-side custom tool. Your orchestrator, the process that reads the session's SSE stream, then makes the authenticated call with its own credentials and sends the output back as a `user.custom_tool_result`.